Michael Moore, Anthropic's Cybersecurity Lead, sets out an order of work for a post-quantum cryptography (PQC) migration in his December 18, 2026 article "Seven security projects for defenders to start now." The first step is an inventory of where the organization uses cryptography across its applications, infrastructure, and suppliers. After the inventory, he recommends assessing the risk, prioritizing, and then making changes.